A manual agentic loop, where your code sends each Claude API request and inspects `stop_reason`, may already treat `pause_turn` as a reason to go around again: it appends the response as an assistant message and repeats the request. That is enough to resume a turn paused by the server-side tool loop's iteration limit, so a dedicated resume block after each request is unnecessary. One piece still has to be there, a cap on how many resumes the loop performs, which prevents it from running forever.